**Where sealed data goes, who reviews, where transcripts go**

Three decisions can travel in one Claude Admin API workspace update when you assign a Google Cloud Storage bucket under Enterprise Frontier Safeguards (EFS), which is in beta. The destination for Sealed Safety Data is `safeguards_storage`, set to type `external` with an `external_storage_id`. Switching Anthropic Human Review off is `human_review`, set to type `disabled`. Storing Transcripts and Safety Cases in the bucket too is optional and uses `transcripts_storage`, type `external` with the same `id`, in that same request. All three sit under `inference_data_privacy`. The change takes a while to apply, so hold traffic that must be stored in the bucket until you see objects arriving.